**Roughly ten times the read cost for a top-level effort change**

A top-level effort change cost $0.052 USD on the prompt side where simply reading the cached 101,000-token conversation cost $0.005 USD. Editing the system prompt, which can draw a 400 error on the Claude API if earlier thinking is returned, cost $0.063 USD. Anthropic measured these single Messages API requests in October 2026 on Claude Haiku 5.5, at long context prices, since each request exceeded 100,000 prompt tokens.